**Finding out when Claude usage credits expire**

A Pro, Max, or Ultra subscriber has two ways to learn when purchased usage credits will run out of time. One arrives without any action: Anthropic emails the subscriber ahead of expiration. The other involves looking the dates up in Claude, where they are listed in Settings on the Usage page. Usage credits pay for Claude at standard API rates beyond a plan's included limits, and any that are unused at expiration are removed from the balance.